The Clinical Trial Protocol Draft Generation demo skill, a sample skill for Claude, includes a sample size step: it uses a statistically significant sample size calculator to determine the treatment arm. This calculation sits alongside the skill's search of FDA guidances and its review of OpenFDA and ClinicalTrials.gov, all in service of an initial phase 2 or phase 3 protocol draft for a new medical device or investigational drug.